At an online retailer, an engineer plans to let three AI agents adjust the same inventory records at the same moment. Nobody has decided what happens if one says restock and another says discontinue. Anthropic's "Building Effective AI Agents" guide lists conditions under which parallel patterns, with agents running simultaneously, should not be used, and her plan touches them. The first is when agents can't reliably coordinate changes to shared state or external systems while running simultaneously. The second is when there is no clear conflict resolution strategy to handle contradictory results from each agent. The third is when result aggregation logic, the step that combines the agents' outputs, is too complex or lowers the quality of the results. She can check her design against all three before running the agents in parallel.